**Q: Eval results came back near zero across the board for our Claude API extraction task. I was about to report that the task is beyond current models. Fair conclusion?**

Hold that report. When every variant lands at about 0%, a bug in the case or the grader is the more common cause; a task that is truly impossible is the rarer one.

A quick test is to run the reference answer, the gold output stored with the case, through the grader. If it fails, the case or grader is broken and the zeros say nothing about the models. Also reread the prompt for an unstated requirement, such as a filename or output format that the grader demands. Treat "impossible" as the explanation only after those checks come back clean.